A developer is designing a progress timeline for an agent that plans conference schedules. When the agent pauses to get guidance from another model, she wants the timeline to show the steps, and she needs to know which events to expect.

With Claude Managed Agents (beta), that guidance comes from the advisor, a model the primary thread consults mid-turn. Each consultation runs in its own thread named `anthropic.advisor` and typically produces five events in this order:

1. `session.thread_created`
2. `session.thread_status_running`
3. `agent.thread_message_received`, which is the advice
4. `session.thread_status_idle` with `stop_reason: end_turn`
5. `session.thread_status_terminated`

She can map each event to a timeline entry. The sequence is only typical: the advice is not guaranteed to come before the idle and terminated events, so her timeline should handle each event by its type and not by its position.